# What an inbox can and can't prove about a Linked billing connection

Under Linked billing, a beta feature of Claude Platform OAuth, a customer's Claude organization pays for an app's Claude API requests, and Anthropic emails that organization's Admin and Billing members about certain events. Here is how far each observation can be trusted.

**"We received a linking email."** The customer approved, and the app's back end exchanged the code. An approval with no exchange sends nothing.

**"We approved again and got nothing."** A customer who is still linked gets no email for a repeat approval. If the scopes differ, a new connection replaces the old one and the customer remains linked.

**"We received an unlinking email."** Only two endings send one: the customer unlinked the app, or the app's back end ended the connection through the API. When the customer did it, a member with the Admin or Billing role clicked the app, clicked **Unlink**, and confirmed in the dialog box. The email doesn't name that person.

**"No unlinking email came, so we're still linked."** This doesn't follow. A connection also ends without email when an Admin of the developer's organization unlinks the customer in the Console, when the back end reuses a refresh token more than 30 seconds after its first use, when the approving test user is removed from **Test users**, or when the app is deleted. Some organizations receive no emails at all.

Linking and unlinking emails point to https://platform.claude.com/keys/linked-platforms, where those members can also see the app's cost this month and set its spend cap.